A brewery owner named Sam accepts that he should plan the structure of his keg-tracking app before coding, but he has no idea what to write down.

Anthropic's Founder's Playbook for AI-native startups gives an exercise for this moment. Before opening Claude Code, Sam opens Claude and describes what he is building:

- the core problem it solves
- the users it serves
- the scale he realistically expects in the next six months

He then asks Claude to help define the architectural principles that should govern his minimum viable product (MVP), the dependencies to avoid given his constraints, and the tradeoffs he is consciously accepting at this stage.

Finally, he saves the output as one or more `CLAUDE.md` markdown files, the project-level instructions for Claude Code. The playbook calls this architectural context document the first artifact of the build and the one every subsequent session depends on.